Organizers of a city marathon want an assistant that produces a sponsor slide deck, a volunteer roster spreadsheet, and a printable course guide. They also want it to follow their own procedure for assigning water stations, which exists nowhere outside the organization.

The Agent Skills beta (`skills-2025-10-02`), launched on October 16, 2025, covered both halves. Skills are folders of instructions, scripts, and resources that Claude loads dynamically for specialized tasks, and the launch offered two kinds:

- **Anthropic-managed Skills** were prebuilt for PowerPoint (.pptx), Excel (.xlsx), Word (.docx), and PDF files, which matches the deck, roster, and guide.
- **Custom Skills** were uploaded by developers through the Skills API's `/v1/skills` endpoints to package domain expertise and organizational workflows, which matches the water station procedure.

Neither kind worked unless the code execution tool was enabled.